**Our accountant needs invoices, and our procurement manager needs to add seats. Which Billing level does each one get in Claude Enterprise?**

Give the accountant a custom role with the Billing admin permission at "Can view." That shows plan details, seat counts, invoices, billing addresses, and usage spend, with no ability to change them.

The procurement manager needs "Can manage," which includes everything visible at the view level and also allows changing seats, updating payment methods, editing billing addresses, and configuring spend limits and extra usage. You can't grant seat changes alone, since Manage covers the whole Billing area.

Set the level on each role's Permissions tab and assign the roles through groups. Both people must have their role set to "Custom" for the permission to apply.